Ola is moving his team's policy-generating script to a new install location and needs to find the Macs whose Claude Code policy still points at the old one. His organization hasn't opted in to logging settings content.

No opt-in is needed. In Claude Code v2.1.274 or later, the `claude_code.managed_settings_resolved` OpenTelemetry event describes the policy helper, a program whose output can serve as the managed settings:

- `managed_settings.helper.path` is the helper's configured `path`. It appears whenever Claude Code selected a helper, with or without `OTEL_LOG_MANAGED_SETTINGS`.
- `managed_settings.helper.entry` is `"policyHelper"` when Claude Code selected a `policyHelper`, and the attribute is absent otherwise.
- `managed_settings.helper.applied` is `"output"` while the helper's own output serves as the managed settings, and `"none"` when it doesn't.

Ola groups events by path to find stragglers, then confirms that migrated machines report `"output"`.